**How does Anthropic get my SPIRE trust domain's signing keys? Which URL do I hand over?**

For Workload Identity Federation with the Claude API, register a federation issuer in `discovery` mode, pointing at the public URL of your SPIRE OIDC Discovery Provider. That provider is the standalone helper that publishes OIDC metadata and a JSON Web Key Set (JWKS) for the trust domain.

```json
{
  "name": "spire-prod",
  "issuer_url": "https://oidc-discovery.prod.example.com",
  "jwks": { "type": "discovery" }
}
```

Anthropic requests `/.well-known/openid-configuration` from the `issuer_url`, reads the `jwks_uri` in the response, and follows it to retrieve the trust domain's signing keys. Those keys are what it uses to validate the JWT-SVIDs, the signed identity tokens that your workloads present.